**Q: Got a client ID for my MCP client. What do I need ready before launching the browser?**

The Model Context Protocol (MCP) authorization flow (specification version 2026-07-28, HTTP-based transports) has the client do four things first:

- Generate PKCE parameters, which provide the `code_challenge` sent now and the `code_verifier` sent later in the token request.
- Include the `resource` parameter.
- Apply the scope selection strategy, which prefers the `scope` from the 401 response's `WWW-Authenticate` header and falls back to `scopes_supported`.
- Record the expected issuer, taken from the authorization server's validated metadata, for checking `iss` on the callback.

After that, the client opens the browser at the authorization URL with `code_challenge` and `resource`, and the browser sends the authorization request to the authorization server.